Order by Cash App, the local food ordering plugin for Claude, includes an interactive ordering view that opens right in the chat. This view comes with a condition: it opens only on clients that support it. The plugin's marketplace listing on claude.com words it this way: "On clients that support it, an interactive ordering view opens right in chat."